`sc.read_10x_h5` is the scanpy function that the totalVI reference in the scvi-tools skill of Anthropic's Bio-Research plugin uses to load CITE-seq output from 10x Genomics Cell Ranger. It is called on `filtered_feature_bc_matrix.h5` with `gex_only=False`. The features are then split by `var['feature_types']`: `'Antibody Capture'` gives the protein data and `'Gene Expression'` gives the RNA.

```python
adata_rna = sc.read_10x_h5("filtered_feature_bc_matrix.h5", gex_only=False)

adata_protein = adata_rna[:, adata_rna.var['feature_types'] == 'Antibody Capture'].copy()
adata_rna = adata_rna[:, adata_rna.var['feature_types'] == 'Gene Expression'].copy()
```